**Side by side: first connection and reconnection in Claude Managed Agents**

Two situations call for opening an event stream on a Claude Managed Agents session (beta). One rule governs both: a stream delivers live updates, and only for events emitted after it opened.

| | First connection | Reconnection |
| --- | --- | --- |
| Risk | Sending before listening creates a race condition | Events emitted while disconnected aren't on the new stream |
| First step | Open the stream | Open a new stream |
| Second step | Send your events | List the full event history and collect the IDs |
| Third step | Read the stream | Read the stream, ignoring IDs the history already returned |
| Extra duty with async tools | None listed here | Answer calls in the history that still await your answer |

The reconnection order matters. Because the Python stream buffers once it is open, events that occur while the history is being fetched are held for the loop. An event could then appear in both places, and the ID set filters out the duplicate.

```python
with client.beta.sessions.events.stream(session.id) as stream:
    history = client.beta.sessions.events.list(session.id)
    seen_event_ids = {past_event.id for past_event in history}

    for event in stream:
        if event.type == "event_start" or event.type == "event_delta":
            continue
        if event.id in seen_event_ids:
            continue
        seen_event_ids.add(event.id)
        match event.type:
            case "agent.message":
                for block in event.content:
                    if block.type == "text":
                        print(block.text, end="")
            case "session.status_idle":
                break
```

In this code, `client` is the Python SDK client and `session` is the session being rejoined. The first `if` passes over `event_start` and `event_delta`, since delta previews aren't enabled on this connection. The second drops known events, and each new ID joins the set before it is handled.